Recording what a migration step cost takes one tab-separated row holding `step`, `timestamp`, `wall_clock_min`, `tokens`, `subagents` and `model`, with `unknown` for any figure that is unavailable and no `key=` prefixes. A valid row looks like this:

```
3	2026-06-11T14:02Z	21	2035336	35	claude-sonnet-4-6
```

The Claude Code Migration Kit's dependency-map prompt has Claude append such a row for its step to `migration/cost-log.tsv`, creating the file with its header if it does not yet exist.